Two months separated a deprecation announcement made on June 5, 2026 from the Claude API retirement date it set, August 5, 2026. Anthropic's advice to developers still using the affected model was to migrate to Claude Opus 4.8. The model being deprecated was Claude Opus 4.1, which appears in requests under the ID `claude-opus-4-1-20250805`.